One reverse proxy at a podcast-hosting company takes in telemetry from a dozen senders. An engineer has just set up trace export for the show-notes generator, which runs on the Claude API, and wants to pick out Anthropic's requests in the proxy log to confirm that they arrive.

Every request in which the Claude API delivers OpenTelemetry spans to a destination (the OTLP endpoint that the organization configured) includes the same identifying header:

```
User-Agent: Claude-Platform
```

Filtering the access log on that value isolates the deliveries and shows which status codes the proxy returned for them. Authentication is a separate matter, handled by the headers set on the destination, such as `authorization`. Once the spans are inside the observability platform, a different identifier finds them: a filter on `service.name` = `claude-platform`.